**Skill and plugin security scanning and migration status**

**Skill and plugin security scanning** affects how admins read Claude Desktop's migration status file, `history-import-status.json`, when moving from a cloud provider to Claude Enterprise. If the setting is locked off for a reason other than HIPAA, for example zero data retention or customer-managed encryption keys, an entry stays `in_progress` and `pending` lists only `skills`. This holds even if the user's folder for Claude (third-party), the app on the cloud provider, has no chats or sessions. Admins should count such an entry as finished.